**Okay, I've installed the OneSignal plugin in Claude Code. Do I need to learn special commands to run its skills, or can I just talk to it?**

You can just describe what you want, and Claude picks the right skill from the plugin's three: setup, credentials and verify. The OneSignal plugin's suggested prompts show the range of requests. To get started, try "Set up OneSignal in this app" or "Add push notifications to my Expo app". For credentials, there is "Upload my APNs .p8 key to OneSignal". When something isn't working, ask "Why isn't my Android push delivering?" And to test the integration, use "Send me a test notification and confirm it arrived".